**In Anthropic's orchestrator tests, how many subagents ran in parallel, and were they all at `high` effort too?**

Up to 25 ran at a time, and their effort depended on the model. On the internal defect-search benchmark (about 22 million tokens in 201 parts, run in October and November 2026), only the orchestrator was set to `high`: Claude Fable 5.2, Claude Fable 5.1, or Claude Opus 5.5. The subagent stayed at its model's default, which is `high` for Claude Sonnet 5.5 and `medium` for Claude Haiku 5.5.

The setup used Claude Managed Agents multiagent orchestration of the `multiagent_20261001` type. One predefined agent served as the subagent, and the orchestrator called it once per part. Inline agents and dynamic workflows were both turned off.